**Should I run tool calls from a response that stopped with `schema_enforcement_failed`?**

*Claude Messages API, strict tool use. Got `schema_enforcement_failed`, but the tool call looks fine to me. Run it anyway?*

No. Discard the whole response and execute none of its tool calls. That `stop_reason` value, which models later than Claude 5.5 can return, marks the rare case where output from structured outputs or strict tool use doesn't match your schema. With the Anthropic Python SDK, check for it before any tool dispatch:

```python
def should_discard(response):
    return response.stop_reason == "schema_enforcement_failed"
```

If `should_discard(response)` is true, skip both the parsing of the content and the tool execution.